`anthropic_beta_memory` is a resource in the Anthropic Terraform provider, whose code lives in the GitHub repository anthropics/terraform-provider-anthropic. Each instance manages one memory, meaning a text document stored at a path inside a memory store. The provider as a whole manages an Anthropic organization and Claude Managed Agents resources as code. It is in public beta, and Anthropic warns that breaking changes may require updates to a configuration.